**When an MCP server needs a separate entry per operating system**

Separate macOS and Windows entries for the same MCP server are needed in the Enterprise Admin Console for Claude Desktop 3P when the server's confidential OAuth client secret comes from a script and the fleet runs both systems. The reason is that a single entry has room for only one path to that script. The field with this one-path limit is **Client secret helper script**.